Twelve megabytes is what the file manager shows for a birdwatching app's zip archive of identification notes and sighting tables. Extracted, the same folder takes up 41 MB. The developer needs to know which number counts before uploading it for Claude.

For a custom Agent Skill on the Claude API, the extracted size counts. A Skill is a directory with a `SKILL.md` file plus supporting scripts or resources, and its total upload size must be under 30 MB, uncompressed, with all files added together. The limit is on the bundle as a whole, so many small files use it up just as one large file does.

A Skill can be uploaded as a zip archive, as individual files, or as a directory through the Python SDK's `files_from_dir()`. Zipping does not change the measurement. At 41 MB this bundle is too big, and the developer trims the sighting tables until the unzipped folder fits.